**Jumping from a log line to the surrounding trace**

An on-call engineer named Devraj reads Claude Code events in a log tool and wants to click from any entry to the turn in which it happened. His workaround is to copy the time of the entry and search a separate trace viewer for something nearby.

Claude Code's tracing, a beta part of its OpenTelemetry export, removes that search. A span is a timed record of one step, such as an API request or a tool call. With tracing on, an event that Claude Code emits while a span is active carries that span's `trace_id` and `span_id`. Devraj can look up those two values in his trace backend.

Tracing is off by default. He sets `CLAUDE_CODE_ENABLE_TELEMETRY=1` and `CLAUDE_CODE_ENHANCED_TELEMETRY_BETA=1`, chooses a destination with `OTEL_TRACES_EXPORTER`, and exports events with `OTEL_LOGS_EXPORTER`.